You can type one message in your terminal, send the next from a browser at claude.ai/code, and follow up from the Claude app on your phone, all within one Claude Code session running on your machine. Each connected device shows the same conversation, along with the current progress of any subagents and dynamic workflows. This cross-device sync is part of Claude Code's Remote Control feature, which lets you work from the local and remote surfaces at the same time.